# Questions and Answers on GPLv3 in the anthropics/skills Notices

**Where does the license appear?**
The file `THIRD_PARTY_NOTICES.md` in the anthropics/skills repository reproduces the GNU General Public License v3.0 as the license for FFmpeg 7.0.2.

**How long do the rights last?**
Section 2 grants them for the term of copyright on the Program, and they cannot be revoked provided the stated conditions are met. It affirms unlimited permission to run the unmodified Program and acknowledges fair use.

**Is a program's output covered?**
Output from running a covered work (the Program or a work based on it) is covered only if that output, given its content, is itself a covered work.

**Can exact copies of the source be sold?**
Section 4 allows any price or no price per copy, in any medium, and allows support or warranty protection to be offered for a fee. Each copy must conspicuously carry an appropriate copyright notice, and each recipient must get the license. Notices about the license, section 7 non-permissive terms and the absence of warranty stay intact.

**Must a modified version show notices in its interface?**
Under section 5(d), each interactive user interface must display Appropriate Legal Notices. These show a copyright notice and explain the lack of warranty, the right to convey the work under the license, and how to view the license. One exception exists: where the original Program has interactive interfaces that omit these notices, the modified work need not make them display them.

**What is Corresponding Source?**
For a work in object code (non-source) form, it is all the source code needed to generate, install, modify and, if the work is executable, run it, including the scripts that control those activities. It leaves out the work's System Libraries. General-purpose tools and generally available free programs are also left out when they are used unmodified and are not part of the work.